An internal gateway at a logistics firm forwards requests from many teams to Claude. Its developer keeps a hand-typed file listing what each model can handle, including the entry for Claude Haiku 4.5, and is tired of editing it manually.

The Models API fits this job. It lets code query a model's limits and capabilities programmatically, and that covers Claude Haiku 4.5, whose Claude API model ID is `claude-haiku-4-5-20251001`. The gateway can ask the Models API for that information instead of depending on values someone copied by hand.

For reference while she makes the change, Claude Haiku 4.5 has a 200K-token context window and a 64K-token maximum output on the synchronous Messages API, and it takes text and images as input while producing text.